An administrator at a university research lab is tidying up custom roles. She wants to find exactly which role let a postdoc add a secret in one Slack channel, but for several other events the list of roles comes back empty and she suspects a bug.

It is not a bug. In the Compliance API feed (`GET /v1/compliance/activities`), the `ccr_agent_proxy_credential_created` activity records a new Claude Code agent proxy credential, and its `authorization_basis.granting_role_ids` array lists the custom roles, such as "rbac_role_01HX...", that granted the actor the per-channel `claude_tag_channel:manage` permission. The array is empty in two cases. When `via_full_manage` is true, the organization-wide Claude Tag management permission authorized the actor, so no per-channel role grant was evaluated. When `via_account_assignment` is true, the actor was assigned directly as channel manager and no role stands behind that assignment.